Interleaved thinking, meaning thinking that occurs between one tool call and the next, comes automatically with adaptive thinking on the Claude API. When an agent loop's requests include the parameter below and the model supports adaptive thinking, Claude interleaves its thinking between tool calls and also determines thinking depth per request.

```
thinking: {type: "adaptive"}
```